A command-line tool for debugging SQL queries has grown branches: is this the first turn, which response `id` is current, was the header attached, what happens when the server forgot the chat? Its maintainer would like less bookkeeping.

For message threads, a beta of the Claude Messages API, the SDK includes a thread helper that builds each request. In Python it comes from `client.beta.messages.thread(...)`. The helper creates the thread on the first turn and continues it on later ones. It adds the `message-threads-2026-08-12` beta header, and it replays the conversation when the API can no longer continue the thread.

One limit matters if the tool ever gains a "resume yesterday's session" option. The helper holds the full conversation in memory only while the helper object exists and saves it nowhere else. A conversation that must outlive the process needs the maintainer's own copy.